**`web_search` and `web_fetch` config entries in Claude Managed Agents**

The `web_search` and `web_fetch` entries in the `configs` array of `agent_toolset_20260401` take more than an on/off switch. In Claude Managed Agents (beta), these entries also accept domain lists, a cap on fetched content, and a search location. Domain lists determine which sites the web tools can reach, the cap limits how much content is fetched, and the location localizes search results. Neither web tool is available on Amazon Bedrock.